A failed request should leave your local conversation record untouched, since a replay sends `history + new_messages` and needs the current turn kept separate. So when you run a message thread yourself on the Messages API (beta `message-threads-2026-08-12`), wait for a successful reply before saving anything. At that point add the turn's new messages and `{"role": "assistant", "content": reply.content}` to the history, and keep `reply.id`, which the next continue request sends as `previous_message_id`.